At a freight company, an engineer has Claude plan delivery routes through the Claude API. He notices two things: the visible text is shorter than the billed token count, and some long answers stop partway.

Both symptoms relate to thinking, the feature in which Claude reasons before answering. Thinking has display defaults, and `display` governs how much of the reasoning is shown. The bill is identical for every `display` value, because `usage.output_tokens` includes the full thinking. Hiding the text saves nothing.

Certain limits also apply to requests that use thinking. The one behind his cut-off routes is likely `max_tokens`, a hard limit on thinking and answer text together. When it is set too low, the answer is cut off. He can raise `max_tokens`, or choose a lower effort level, at which Claude thinks less often and for less time, though hard tasks can lose quality.